**Packaging Claude Code extensions so others can use them**

After building up a set of Claude Code extensions, you may want to group them into one unit and pass it along to other people. The feature for bundling a feature set and sharing it is the plugin. Skills that arrive this way are usable by subagents too, since a subagent can discover and invoke plugin skills through the Skill tool. For hosting a whole collection of plugins, Claude Code has a companion feature, marketplaces.